# Troubleshooting: users still run the old copy of a Claude Code plugin

**Symptom.** You pushed changes to your Claude Code plugin, but users don't have them. The cause depends on how they obtained the plugin.

**Case 1: they added your marketplace from its repository.** A marketplace is the JSON catalog that lists your plugin. Ask a user to run `claude plugin update`. This output points to the version field:

```text
<name> is already at the latest version (1.0.0).
```

Your `plugin.json` sets `version`, and you pushed commits while leaving that value unchanged, so these users keep the old copy. Two versioning schemes avoid this:

* Increment `version` in `plugin.json` with every release.
* In a git-hosted marketplace, leave `version` out, and Claude Code uses the commit SHA in its place.

**Case 2: the version is right, but users expected the update to arrive by itself.** Fetching new versions in the background is the job of auto-update. That setting belongs to the user and applies per marketplace, and for a marketplace you run yourself automatic updates are off. Tell users to update with the command.

**Case 3: they never used a marketplace.** When a plugin lives in a git repository, people can clone it and load the checkout, or start Claude Code from the shell with `--plugin-url` pointing at a `.zip` attached to a release. Getting your next version is a manual step on both paths: those with a clone pull again, and those using the `.zip` download again.